**How Claude Code goes beyond text in, text out**

Receiving text and replying with text is all that most AI assistants do. Claude Code can also decide that executing code is the next step toward finishing a task, and then execute it. What makes this possible is its tools, the capabilities an agent calls on to act, and they form the backbone of how Claude Code and other agents operate.